Showing what a market covers and what it leaves out usually calls for four elements on one pitch deck slide: in-scope segments with examples or key players, out-of-scope segments with examples, text defining the market, and a rationale for the chosen scope. Since the included and excluded lists are parallel, their formatting should match. Anthropic's Pitch Agent plugin describes this as the typical market definition slide in the Content Mapping Reference of its pitch-deck skill, found in the anthropics/financial-services repository.